**Renderer option naming drift in the Zoom Probe SDK**

Renderer option naming drift is one of four compatibility risks that the partner-built Zoom plugin for Claude lists for the Zoom Probe SDK (`@zoom/probesdk`). The term means that the renderer option's name is inconsistent across docs and examples. The plugin's versioning and compatibility reference records two spellings:

```
type
rendererType
```

The reference flags the mismatch without saying which name applies to which release. The Zoom plugin is published in Anthropic's knowledge-work-plugins GitHub repository.